**Q: I'm adding a `company` sub-object to my contact schema for Claude structured outputs. Does it inherit `additionalProperties` from the parent?**

Don't rely on the parent: set `additionalProperties` to false on the nested object as well. A raw JSON schema for Claude structured outputs (responses that follow a schema you send) needs that setting on every object, at any depth. In Python the value is `False`; in JSON, YAML and TypeScript it is lowercase `false`.

```python
schema = {
    "type": "object",
    "properties": {
        "name": {"type": "string"},
        "company": {
            "type": "object",
            "properties": {"city": {"type": "string"}},
            "required": ["city"],
            "additionalProperties": False,
        },
    },
    "required": ["name", "company"],
    "additionalProperties": False,
}
```

Both the root and `company` carry the setting here. Pass the finished schema under `output_config.format`.